**How do I change how much detail the chat shows in Claude Desktop's Code tab? I can't find a setting for it.**

What you're looking for is called a view mode, and it determines how much detail appears in the chat transcript. Open the **⋯** menu that follows the session title, choose **Transcript view**, and select a mode. In case your menu shows **View options** instead, select that first, and you'll find the modes listed under **Transcript view**. There's a keyboard route too: pressing **Ctrl+O** cycles through the modes, and the shortcut is identical on macOS and Windows, so Mac users press Ctrl rather than Cmd.